**Q: Oops. A colleague archived our support agent in Claude Managed Agents thinking it worked like archiving an email. How do we restore it?**

There is no restore. Calling `POST /v1/agents/{id}/archive` is permanent, and no unarchive operation exists. The archived agent is read-only. Sessions that already exist keep running, but no new session can reference that agent.

Every session needs an agent that it can reference by ID, so starting new sessions means creating another agent with `POST /v1/agents` and pointing your session-creation code at it.

Agents have no `delete`, which makes archive the terminal state of an agent's lifecycle, not a tidy-up step that can be reversed. Never archive a production agent as routine cleanup.